Just two parameters accompany the person who is asked to approve a Claude Platform OAuth (beta) request: the app's `client_id` and a `request_uri`. They go to the approval page, `https://auth.claude.com/oauth/authorize`. The rest of the request has already been delivered by then. The app's back end posted it earlier and received HTTP 201 with the `request_uri` and an `expires_in` value. The endpoint that accepts that earlier `POST` is the pushed authorization request (PAR) endpoint, `https://auth.claude.com/v1/oauth/par`.